Delete project does not roll back. When this Compliance API endpoint (Claude Enterprise only) removes some sessions of a project in claude.ai's new projects experience and then returns a 429 or a 503 with no error code, the removed sessions stay deleted. A project holding many sessions can take several calls to delete in full. Export anything that must be kept before the first call, since even a failed call can remove sessions.